**Keeping likely secrets out of commits**

Files that likely contain secrets are ones Claude is now instructed to leave out when it commits. The improvement covers two situations: commits made on newer models and commits made in PowerShell. It takes the form of guidance to Claude about what not to commit, and it arrived in version 2.1.327 of Claude Code, Anthropic's agentic coding tool.